A constituent services office relied on a shared project in Claude for Government Web whose instructions set the tone for everything staff wrote there. The supervisor, Carla, converted those instructions for the desktop app, but notices that some replies don't follow them.

What she made is a skill, which teaches Claude one task. In Claude Desktop connected to Claude for Government, a skill applies only when a task matches it or when the user selects it. A request that falls outside it won't pick up the instructions unless the staff member selects the skill.

If Carla's team needs the instructions in every conversation, there is an alternative. The desktop app has no shared projects, but each person can keep their own copy of the project, which holds instructions for Claude. The docs page Replace shared projects shows how.